`BetaManagedAgentsWebFetchToolConfigParams`, `BetaManagedAgentsWebSearchToolConfigParams` and `BetaManagedAgentsBashToolConfigParams` are per-tool config types in Anthropic's typed SDKs for Claude Managed Agents. Each describes a `configs` entry, meaning an override for one tool in `agent_toolset_20260401`. They belong to a union of eight members, one for every built-in tool, and the `type` field is the discriminator that tells the members apart.